A podcast producer works with a research assistant on one episode for days. To stop the history from ballooning, the developer deletes the oldest ten messages at intervals, and early decisions about guests vanish with them.

Claude Platform offers three ways to manage a growing conversation. Threshold compaction is automatic: when the conversation reaches a token threshold, the API summarizes older context inside the request. It suits a developer who does not want to choose the moment.

On-demand compaction, a Messages API feature, replaces the earlier messages with a summary that Claude writes when the application asks for it. The app could ask once the producer finishes a segment.

Context editing, also in the Messages API, clears selected content from the history as it grows, such as old tool results or old thinking blocks. It fits when the bulk is stale lookup output.